Two features ship in a warehouse-safety product built on Claude. One turns sensor logs into a nightly report with no input from users. The other lets supervisors type questions to the model. The developer wonders whether promising clients no-retention handling involves the same paperwork for both.

The answer turns on whether people can steer the model. Some companies can offer zero data retention (ZDR) to their customers, called end customers, on certain models. To offer it in promptable offerings, a company must accept terms and check which end customers are eligible. The question box, where supervisors prompt the model, points to that path.

The nightly report is a different case. When the people using a product can't direct or prompt the model, the company should first check whether it needs the terms. That check is a required first step, so the developer shouldn't presume an exemption or an obligation.